matter-workspace is a skill in AI Governance Legal, a Claude marketplace plugin, that manages matter workspaces. Its actions are new, list, switch, close, or detach (practice-level). The skill supplies file-management logic whose purpose is to keep the context of one client or engagement separate from the context of every other client or engagement.